**Which skill, which version and who shared it: automatic skill shutoffs**

After a skill is switched off automatically for a member, the Claude Compliance API can show which skill it was (`skill_id`, `skill_name`) and which version the member held right before the shutoff (`skill_version`, omitted if unknown). If sharing was what enabled the skill in the first place, the sharer appears in `shared_by_user_id`. None of these four fields is required. They belong to the `claude_skill_auto_disabled` activity returned by `GET /v1/compliance/activities`.